**Pull request comment: please don't sort by score to build train**

*The change under review picks the train slice for hill-climbing our Claude-powered app by ranking the baseline results and taking the lowest scorers. Train is the slice whose transcripts the analyzer reads to propose changes; test is scored but never opened.*

I see the intent: the analyzer needs failures to learn from. Selecting on baseline score causes two problems, though. The analyzer would see nothing but pathological cases and tune the app for that tail. Those same cases also drift back toward the mean when re-run, whether or not we changed anything. We would then see train improve nicely while test sits still, which is the signature of this mistake.

Requested changes:

1. Draw the split at random, stratified by `tags[0]`. Baseline score should play no part in the draw.
2. Get failures through size. Train should be big enough to contain somewhere between a handful and a couple dozen failing cases. The analyzer remains free to concentrate on those failures inside train.
3. After the baseline run, compare the train mean with the test mean. If they differ by more than noise, draw again before round 1.
4. Write the chosen IDs to `_state.json` using the exact `prompt_id` values from `baseline/results.jsonl`. Our runner sanitizes ids for file paths, so its rows carry the sanitized form, and the original ids would not be the right ones to record.
5. Leave the split alone from then on. It is fixed once and does not change between rounds.